**Matching a failure to its error value in the Zoom Video SDK for Web**

An action that needs a host or manager corresponds to `INSUFFICIENT_PRIVILEGES` in the Zoom Video SDK for Web, and not being in the meeting corresponds to `IMPROPER_MEETING_STATE`. A duplicated operation is `INVALID_OPERATION`, while wrong parameters are `INVALID_PARAMETERS`. An unavailable service is `INTERNAL_ERROR`, a timeout is `OPERATION_TIMEOUT` and a locked property is `OPERATION_LOCKED`. The Zoom plugin's web reference in anthropics/knowledge-work-plugins defines these seven strings as the `ErrorTypes` union.

```typescript
const needsHostOrManager: ErrorTypes = 'INSUFFICIENT_PRIVILEGES';
const notInMeeting: ErrorTypes = 'IMPROPER_MEETING_STATE';
```